During code review at a museum audio-guide company, a reviewer spots an inconsistency in the release pipeline. The step that sets up the tour-writing agent sends a beta header, while the step that publishes the curators' style guidance sends none. She flags the second step as a bug.

Both steps are correct, because they call different parts of Claude Platform. Creating an agent in Claude Managed Agents uses the beta header value `managed-agents-2026-04-01`. The style guidance is a custom skill, a reusable package of expertise created in your organization, and its definition is managed through the separate Skills API. That API is out of beta and needs no beta header.

The two meet when the skill's `skill_id` is listed in the new agent's `skills` array. That request is agent creation, so it carries `managed-agents-2026-04-01`.